Reviewer tokens are poorly spent on classes of mistakes that models have stopped making as they got smarter. That was the argument Ramp Staff Software Engineer Austin Ray offered when the Office Hours conversation with Boris Cherny turned to cost controls and code quality. The practice he drew from it is that Ramp adjusts, as time goes on, the things its reviewers are looking for.